**The one authorization server allowed to lack grant checks**

Missing any required check ordinarily disqualifies an authorization server from accepting workload authorization grants from a self-hosted Claude Managed Agents deployment. A single open-source product is exempt, although it doesn't check `typ`, `agent_id` or `resource`, because a dedicated setup compensates. That setup stands in for the first six general trust steps. The seventh, giving the operator the issuer URL, token endpoint, scope names and any client ID, isn't replaced. The product is Keycloak.